**Q:** My agent crashed on its third tool round. The code expected a thinking block first, because the opening response had one. Is the API being inconsistent?

**A:** The API is behaving as designed, and the bug is in that expectation. Adaptive thinking starts over for every request, so an earlier response tells you nothing about the next. In a tool loop on a supported model such as Claude Opus 5.6, Claude can think before the first tool call, after any tool result, or not at all.

Your code has to handle responses with thinking blocks and without them. Check each block's type instead of relying on position, as in this Python SDK loop:

```python
for block in response.content:
    if block.type == "text":
        print(block.text)
```